**Keeping the Skills beta from applying to every request**

To avoid needing code execution on every call an Anthropic client makes, a developer should enable the Skills beta one request at a time. Building the client as `Anthropic(default_headers={"anthropic-beta": "skills-2025-10-02"})` has the opposite effect, because the beta then applies to all requests and each of them requires code execution. The CLAUDE.md of the Skills cookbook in anthropics/claude-cookbooks recommends the per-request parameter on `client.beta.messages.create()`, written as `betas=["code-execution-2025-08-25", "files-api-2025-04-14", "skills-2025-10-02"]`.